Debugging order matters when a request to the beta Claude Tag API fails for a Claude Enterprise organization. Step one applies to anyone using an SDK or the `ant` CLI: upgrade to the newest release. Next, read the error body, which follows the same format as other Claude API errors, and see whether it names a specific cause. If it doesn't, act on the HTTP status alone. If it does, the cause appears in `error.details.error_code`, and you look that code up in the list of error codes.